`COST_BASIS_INVENTORY`, the TRES Finance Cost Basis Inventory report, is triggered through the `transaction` query and not through `organizationBalance`, according to the tres-report-create skill in the TRES Finance plugin for Claude Code. It takes these filters:

```
children_Asset_AssetClass_In: [String]
children_BelongsTo_In: [String]
```

The first is required and must hold exactly one asset-class id. The second is optional and may hold at most one value. With no asset class or with several, the report finishes with `status: ERROR` ("must select exactly one asset class").